**Q: If a webhook arrives from `153.61.208.0/20`, that proves it belongs to my Anthropic account, right? I was going to skip any other check.**

No, the source address can't tell you that. Anthropic's outbound ranges, `160.79.104.0/21` and `153.61.208.0/20`, are the addresses Anthropic connects from when it sends requests to customers' systems, and every Anthropic customer shares them. A request from either range establishes one thing: it passed through Anthropic. It says nothing about which customer caused it, so traffic triggered by another organization would match your rule just as well as your own. You can keep the IP rule, but don't make it your only access control.